`shared.subject`, `shared.standard_code` and `shared.standard_text` are three keys of `differentiation.json`, the file written by the `k12-lesson-differentiation` skill in Anthropic's anthropics/k12-teacher-skills repository. Under the skill's ELA (English language arts) mapping, the first is set to the string `"ELA"`. The other two hold the CCSS-ELA standard, meaning the Common Core standard for English language arts, and they hold it verbatim.

```
shared.subject: "ELA"
shared.standard_code / shared.standard_text: the CCSS-ELA standard, verbatim
```